**Q: We already have a federation rule in our Anthropic organization. Can Terraform take it over, or do we have to recreate it?**

You can import it. The `anthropic_federation_rule` resource in the Anthropic Terraform provider supports import, and an existing rule is identified by its ID. With the `terraform import` command, pass the resource address first and the rule's ID second:

```shell
terraform import anthropic_federation_rule.example_federation_rule '<federation_rule_id>'
```

Here `example_federation_rule` is the name of the resource block in the example configuration, so use your own block's name. Replace `<federation_rule_id>` with the ID of the federation rule you want Terraform to manage.